A video editor asks Claude, in the Claude tab of Claude Desktop, to send large clips to the studio's asset server. He worries that a slow transfer, or a coffee break before he approves it, will use up the three-minute limit.

The managed setting involved is `mcpToolTimeoutSec`, the timeout for calls to MCP servers. Claude Desktop v19.56994.1 (2026-12-22, also covering 19.56994.0) changed its behavior when unset: calls in the Claude tab to servers that exchange files no longer count the user's approval and the file transfers toward the 180 seconds.

Limits remain. The server itself still has 180 seconds to answer, and the whole call can take up to an hour. The change applies only if the key is unset, so the studio's administrator leaves it without a value on that release or later.